Count the sandbox containers when a tool call hangs on self-hosted Claude Managed Agents under Docker Compose, a stack for development:

```bash
docker ps --filter label=cma-server.sandbox
```

Ten entries mean no worker is free, and the call completes only once a worker picks up its session. Exit the chat with Ctrl+C, retire every unused session, and afterwards return with `ant beta:sessions connect "$SESSION_ID"`. The `ant` CLI command that retires a session, run once per unused ID, is:

```bash
ant beta:sessions archive --session-id <session-id>
```